A genealogy assistant that searches digitized parish registers packs its lookup functions, research rules, retrieved records and the chat so far into every call. The developer wants each of those parts reused separately, so that fetching new records doesn't force the rules to be processed again.

Prompt caching in the Claude Messages API fits this. A request can carry four cache breakpoints, each one a `"cache_control": {"type": "ephemeral"}` field that closes a cached segment. A research assistant with a document knowledge base can spend them like this:

1. The last tool definition, which caches all tools.
2. The system text block holding reusable instructions.
3. The system text block holding RAG context (the retrieved documents).
4. The final user message, which caches conversation history incrementally.

A change at one breakpoint invalidates that segment and those after it, while the earlier segments remain valid.